**Q: I set one 2-minute read timeout across the whole ingress for our self-hosted Claude Managed Agents server. Good enough?**

It is right as the default, but Git requests need their own rule. On the load balancer or ingress in front of the `cma-server` Service on Kubernetes, give paths matching this pattern a read timeout of 10 minutes:

```
^/cma-[a-z]+/git/
```

Everything else stays at 2 minutes. While you are editing that configuration, check the body limit too: the front end has to accept request bodies up to 32 MiB. If your applications use the Files API, 32 MiB is not the figure to stop at, since uploads call for higher limits.